**Do Claude Code and the Claude Agent SDK need their own Workload Identity Federation setup?**

*My federation profile already works with the Anthropic SDK. I assumed those two tools have separate auth and I'd have to configure each again.*

No extra setup is needed. Claude Code and the Claude Agent SDK pick the active profile (a named configuration file) in the same order the Anthropic SDK uses. They look at `ANTHROPIC_PROFILE` first, then at the contents of `<config_dir>/active_config`, and finally use the literal name `default`. Because the resolution order is shared, the Workload Identity Federation profile you already configured authenticates Claude Code and the Claude Agent SDK as well.